"Computing environment" is the name for the sandbox that a developer supplies when building with Claude's computer use tool (`computer_toolset_20260801`, a client toolset on the Claude API). The sandbox is required so that Claude can interact safely with applications and the web. It has five components:

1. A virtual display that renders the desktop.
2. A desktop environment that gives Claude a consistent graphical interface.
3. Preinstalled applications for completing tasks.
4. Tool implementations that turn Claude's requests into real operations.
5. An agent loop program that sends actions to the environment and returns results to Claude.